"Main eval agreed and baseline measured" is an item in the plan's status list that Claude ticks only after the person has replied to the post-baseline check-in question. Until that reply comes, Claude makes no changes to the multi-agent system, so no subagent is merged or folded. Both instructions close the Baseline step of the skill in the GitHub repository anthropics/single-agent-loop-kit.